**Q: Project sharing vs. public projects in the Compliance API: what's the difference? Does "public" mean the open internet?**

"Public" here refers to everyone in the organization. The Claude Compliance API endpoint `GET /v1/compliance/organizations/{organization_id}/settings` returns two project-related booleans. `project_sharing_enabled`, labeled "Share projects" in the admin settings, reports whether members can share projects. `public_projects_enabled`, labeled "Public projects", reports whether members can share projects with everyone in the organization. Read the first for the general ability to share and the second for the organization-wide audience. Both values are the enforced state after all policies are applied, so they may differ from what is configured in the admin console.